**My understanding is that Terraform can show me which roles an Anthropic RBAC group has, but that the attachment itself is managed somewhere else. Is that correct?**

Yes. The `anthropic_rbac_group` data source in the Anthropic Terraform provider (`anthropics/anthropic`, public beta) has an attribute called `role_ids`, a List of String holding the IDs of the RBAC (role-based access control) Roles attached to the RBAC Group. Role attachment is managed in the admin settings and is read-only on this API, so attaching or detaching a role happens in the admin settings, and the data source reports the result.

```hcl
data "anthropic_rbac_group" "example" {
  rbac_group_id = var.rbac_group_id
}

output "role_ids" {
  value = data.anthropic_rbac_group.example.role_ids
}
```